**Extracted MCP bundle files and uninstall prompts in Claude Code**

Files extracted from a plugin's MCP bundles, the `.mcpb` and `.dxt` files, are deleted along with the plugin as of Claude Code 2.1.326. They are kept if a different plugin relies on the same bundle. Answering the related questions changed in that release too: pressing `y`, `n` or `u` stopped working, and the choice is made from a list with the arrow keys and Enter, with Esc to cancel. This list format covers the uninstall, remove and switch questions in `/plugin`.